**Missing execute permission on the Claude Managed Agents binaries**

Binaries from the self-hosted Claude Managed Agents release archive must be executable by other users, or the server container in the Docker Compose stack can't launch them. One way they lose that permission is at extraction time, when `tar` runs in a shell whose umask is stricter than `022`. The repair has two parts, setting the umask to `022` and then unpacking the archive a second time:

```bash
umask 022
tar -xzf <archive>.tar.gz
```

Here `<archive>` is the file's name minus `.tar.gz`.